The on-call runbook at a community radio station is a folder of shell scripts, with no SDK installed on the machine. Volunteers need commands to hold, resume and permanently retire the agent that assembles the overnight playlist notes.

Raw HTTP covers all three. The job is a scheduled deployment in Claude Managed Agents, a beta feature that runs an agent on a cron schedule, and its lifecycle endpoints are:

- `POST /v1/deployments/{deployment_id}/pause` suppresses future scheduled triggers, while running sessions continue.
- `POST /v1/deployments/{deployment_id}/unpause` resumes from the next occurrence, without backfilling missed triggers.
- `POST /v1/deployments/{deployment_id}/archive` is terminal: the schedule stops and no further modification is possible.

Without an SDK, the script must send the beta header itself:

```bash
curl -fsSL -X POST \
  "https://api.anthropic.com/v1/deployments/$DEPLOYMENT_ID/pause" \
  -H "x-api-key: $ANTHROPIC_API_KEY" \
  -H "anthropic-version: 2026-10-21" \
  -H "anthropic-beta: managed-agents-2026-04-01"
```

Swapping the last path segment gives the other two commands.